While reviewing the token-renewal job of a property-maintenance chatbot, an engineer finds two habits: the app's JWT is loaded once at startup, and the originally approved permissions are repeated in every renewal request.

Both have to change for Linked billing in the Claude Platform OAuth beta. A refresh request must not contain a `scope` parameter. The client assertion, the JWT from the identity provider that authenticates the app, must be read from its file anew for every refresh. In this Python example, `tokens` holds the customer's stored tokens:

```python
import os
from pathlib import Path

CLIENT_ID = "clid_01ABcDeFgHiJkLmNoPqRsTuV"  # your app's client ID
JWT_BEARER = "urn:ietf:params:oauth:client-assertion-type:jwt-bearer"


def client_assertion() -> str:
    return Path(os.environ["CLIENT_ASSERTION_FILE"]).read_text().strip()


request = {
    "grant_type": "refresh_token",
    "refresh_token": tokens.refresh_token,
    "client_id": CLIENT_ID,
    "client_assertion_type": JWT_BEARER,
    "client_assertion": client_assertion(),
}
```

The body is posted as JSON to `https://auth.claude.com/v1/oauth/token`, and `client_assertion()` is called each time it is built.